After signing an agreement under which Anthropic would not keep its prompts and responses, a media company's IT administrator was asked for a list of which tools that agreement actually covered. Staff used several Anthropic products, and she did not want to guess.

The agreement in question is a zero data retention (ZDR) agreement, and its scope is limited to three groups. The first is eligible Anthropic APIs. The second is Anthropic products that run on the company's Commercial organization API key, a group that includes Claude Code accessed via the API. The third is Claude Code for Enterprise plans. Nothing outside those three falls under the agreement. Anthropic's Developer Docs describe which APIs are eligible, and the Claude Code Docs cover Claude Code on Enterprise plans. Even within scope, Covered Models still require limited data retention and review.